The MCP SDK Working Group implements accepted SEPs, the proposals through which Model Context Protocol (MCP) changes are put forward, but it neither authors nor owns sections of the specification. Ownership of a protocol change rests with the relevant working group or the Core Maintainers. As a downstream consumer of accepted SEPs, the SDK Working Group coordinates reference-implementation timing with the group that originated the change. It also gives per-language SDK maintainers a forum to share implementation experience and to surface specification ambiguities back to the Core Maintainers.